Aiko, a junior developer at a travel agency, has just switched her booking bot to receive Claude's replies as they are written. She logs the traffic expecting one large object and finds a run of many short messages instead. She wonders whether something broke.

Nothing is wrong. When a Python tool loop calls `client.messages.stream(...)` on the Messages API, the response arrives as a series of server-sent events. These are small JSON messages, and each one has a `type` that says what kind of event it is. This one, for example, marks the end of a part of the response:

```text
{"type": "content_block_stop", "index": 0}
```

Aiko's code can read the `type` of each event to decide what to do. An event of type `content_block_start` is the one that tells her a new part, such as a tool call, has begun.